**Searching a Claude Code conversation with terminal tools or an editor**

Under fullscreen rendering, a Claude Code conversation can be handed to tools outside the transcript viewer, the view that `Ctrl+O` toggles. To make the whole conversation searchable by `Cmd+F`, tmux copy mode or similar native tools, send it to the terminal's own scrollback by pressing `[` in the viewer. To read it in the editor named by `$VISUAL` or `$EDITOR`, by way of a temporary file, press `v`. Neither key is available without fullscreen rendering.